Keeping AI within guardrails is handled in two layers, according to Glean's Claude Marketplace listing. In the first, information stays inside the access boundaries that an organization has already set, because Glean enforces existing source permissions, meaning the permissions on the systems where the information originates. The second layer brings detection of sensitive content along with AI security controls, and it is named Glean Protect.